To read from Terraform which channels of one Slack workspace are set up for Claude Tag, a configuration needs a list of those channels with their identifiers, timestamps and settings. The public beta provider `anthropics/anthropic` supplies this through its `anthropic_beta_claude_tag_slack_channels` data source. Every channel appears as one element of the read-only `items` attribute, carrying `id`, `slack`, `settings`, `sources`, `created_at` and `updated_at`. Within an element, `slack` holds the identifiers that Slack itself uses for that channel.

```hcl
data "anthropic_beta_claude_tag_slack_channels" "example" {
  slack_workspace_id = "T0123ABCD"
}

output "channels" {
  value = data.anthropic_beta_claude_tag_slack_channels.example.items
}
```